**I work in HR and I'm curious what Canto's people side actually did to get employees using Claude. Were there specific programs?**

There were three concrete steps, as CEO Wain Kellum told Anthropic. First, Canto's People team launched a program called AI FYI. It pushed out weekly enablement, created space for live share-outs, and built a Slack community where team members share AI learnings, successes, and failures as they experiment. Second, Canto asked every manager to include a touchpoint on Claude in their weekly 1:1s. Third, the company integrated AI goal setting into its performance cycle, which runs twice a year.